**Claude Meetings (beta) and Google Calendar**

Claude Meetings is a beta feature that also uses the user's Google Calendar connection to Claude. It works differently from the privacy and data handling terms that describe the Google Workspace connectors for Gmail, Calendar, and Drive. Those terms, such as Claude accessing data only when the user asks a question or requests an action that needs it, should not be assumed to describe Claude Meetings.